**North Stars in Human-Agent Teams**

Anthropic's article "Building effective human-agent teams," written by Kristen Swanson of the company's Education team and dated June 24, 2026, devotes its third lesson to making agents more proactive. Some agents at Anthropic simply complete assigned tasks, but the article says the most important ones suggest new projects and workstreams. This often happens when a team that has already provided rich context and clear roles adds a north star.

A north star is an ambitious, wide-reaching goal that helps a team decide which tasks and workstreams are the right ones. At Anthropic, setting it is always a human job. People discuss, debate and document the goal, and they root it in the company's mission and business goals.

After the goal is in writing, humans share it with the team's agents and explicitly name which of them may recommend new workstreams. The article explains this selectivity by noting that it is unlikely every agent will have the prerequisite skills and trust to suggest work successfully.

One internal tools team adopted the north star "make product onboarding more helpful." An agent on that team proactively recommended copy revisions to the error messages in the onboarding flow, and the article reports that these changes measurably increased onboarding success the following week.

Swanson places the north star among healthy team habits known for decades, together with clear roles, strong documentation, a shared bar for quality and room to learn from mistakes. In the article's view, agents make it even more important not to skip them. For building multiplayer agents, meaning AI models that work with many different humans at the same time, it points readers to agent teams in Claude Code or to Claude Tag.